**Content preservation under Access Transparency**

Access Transparency is the Claude Platform feature that records human access to an organization's data by Anthropic personnel and delivers those records through the Compliance API Activity Feed. Besides views of content, it records a second kind of action called preservation.

Preservation means that Anthropic keeps specific content past the end of the standard retention window. It is rare. One example is a safety review that confirms severely harmful content which an ongoing investigation still needs. The action is logged and visible to the customer, because an event of type `cmek_preserve` is written to the organization's feed.

A person usually reviews the content before it is preserved, but human involvement is not what triggers the record. An automated safety pipeline can also initiate preservation, and the same event is written. The event documents a change in the content's retention state, whoever or whatever caused that change.

Preservation has an additional meaning for organizations that use a customer-managed encryption key (CMEK). Anthropic re-encrypts the preserved content outside the customer's key, which lets the investigation proceed without depending on that key. The `cmek_preserve` event is the customer's record of this key movement. Only the preserved content moves, and everything else that is retained stays under the customer-managed key.

The event's `reason_code` field explains why the content was kept. Two codes describe preservation:

- `policy_violation_investigation` applies when content was preserved during a Trust and Safety investigation of a policy violation.
- `csae_report` applies when content was preserved as evidence for a child safety (CSAE) report.